**How to create a Message Batch with the Python SDK**

A Message Batch groups several Claude Messages requests for asynchronous processing. You create one by passing a list to the `requests` parameter. Every item in that list has two parts: a `custom_id` that identifies the request, and a `params` object with the standard Messages API parameters, such as `model`, `max_tokens` and `messages`.

1. Import the helper types. `Request` lives in `anthropic.types.messages.batch_create_params`, and `MessageCreateParamsNonStreaming` lives in `anthropic.types.message_create_params`.
2. Pick a unique `custom_id` for each request. It may have 1 to 64 characters, limited to letters, digits, hyphens and underscores (`^[a-zA-Z0-9_-]{1,64}$`).
3. Call `client.messages.batches.create`.

```python
import anthropic
from anthropic.types.message_create_params import MessageCreateParamsNonStreaming
from anthropic.types.messages.batch_create_params import Request

client = anthropic.Anthropic()

message_batch = client.messages.batches.create(
    requests=[
        Request(
            custom_id="my-first-request",
            params=MessageCreateParamsNonStreaming(
                model="claude-opus-5-6",
                max_tokens=1024,
                messages=[{"role": "user", "content": "Hello, world"}],
            ),
        ),
    ]
)

print(message_batch)
```

The call returns the batch object rather than the model's replies. Its `type` is `message_batch`, its `id` looks like `msgbatch_01HkcTjaV5uDC8jWR4ZsDV8d`, and its `processing_status` is `in_progress`. Three fields start as `null`: `ended_at`, `cancel_initiated_at` and `results_url`. The `expires_at` timestamp falls 24 hours after `created_at`. Keep the `id`, because it is what you use to poll the batch until its status becomes `ended`.